A journaling app's backend runs on Azure, and the product manager adds three requests: let people log in with their Claude account, create a profile record for each user through the API, and have another model answer when the first one can't.

None of the three works directly on Claude in Microsoft Foundry, but each has a replacement:

- **Signing in with Claude** is unsupported. Create the app in an organization on the first-party Claude API instead.
- **User profile endpoints** (`/v1/user_profiles`) are unsupported. Create the profiles on the Claude API instead.
- **Server-side fallback**, set with the `fallbacks` parameter, is unsupported. Use the client-side fallback pattern instead, which puts the fallback logic in the app's own code.

These gaps apply to both Foundry hosting options, so switching a deployment from Hosted on Azure to Hosted on Anthropic does not close them.